**Q: Python SDK. How do I turn on fallback credit, and what do I pass when I have no token?**

Fallback credit, which bills a retry of a refused Claude request at cache read prices, is in beta. Call `client.beta.messages.create` with the beta header `fallback-credit-2026-07-01` in `betas`, and put the refusal's credit token in `fallback_credit_token`. Writing `token or anthropic.omit` drops the parameter when there is no token, so one helper serves both the first request and the retries:

```python
client = anthropic.Anthropic()

def send(model, messages, token=None):
    return client.beta.messages.create(
        model=model,
        max_tokens=1024,
        cache_control={"type": "ephemeral"},
        messages=messages,
        fallback_credit_token=token or anthropic.omit,
        betas=["fallback-credit-2026-07-01"],
    )
```